**Can I stay on App Attest for the whole dev loop?**

*I figured I'd configure App Attest on day one and never create an API key, so my Simulator builds match production. Is that a reasonable plan with Claude for Foundation Models?*

That plan fails in the Simulator, which has no way to perform App Attest, Apple's check that an installation is a real build of your app. With this beta Swift package (OS 27 betas), use a Developer API key scoped to one workspace while you iterate in the Simulator, and change to App Attest for runs on a physical device:

```swift
// Simulator
ClaudeLanguageModel(name: .sonnet5, auth: .apiKey("YOUR_API_KEY"))

// Physical device
ClaudeLanguageModel(name: .sonnet5, auth: .appAttest(clientID: "clid_..."))
```

Keep the key out of release builds, since it can be extracted from any shipped app.